CA replacement, the task of replacing the certificate authority (CA) on an MCP tunnel in Claude Enterprise, has to be complete before a certificate option change starts. A certificate option change replaces the running install with a second install that uses the new option. If a CA replacement is still in progress, finish it, and only then begin the steps for adding the second install.